A large retailer with a negotiated discount uses a competitor-research assistant that searches the web. The retailer allowed the assistant $1,000 a month, and requests are now being refused although the bill is still below that figure. Its finance team reports a counting error to the developer.

The gap is expected. The assistant uses Linked billing, the beta Claude Platform OAuth feature that charges Claude API usage to the customer's Claude organization, and the $1,000 is the app's spend cap, the monthly limit on what it can bill that customer. The cap counts token costs and web search fees at list prices, before any negotiated discount is applied. What the cap counts and what the customer is billed can therefore differ, and a discounted customer can reach the cap before the bill does. An Admin or Billing member can raise it with **Edit spend cap** on the Linked platforms page.